The team behind a true-crime trivia app adds `resumption` to all retries through a shared wrapper. A retry that carries a fallback credit token now fails with a 400 and `resumption_token_required`, and no resumption token exists to add.

This is a separate cause of that code in Resumable Messages, the Claude Platform beta with the header `resumption-2026-10-08`: the request holds a fallback credit token but no resumption token. A fallback credit token is issued for a request made without Resumable Messages, so its retry has to match and go out without `resumption` as well.

The team should change the wrapper to leave `resumption` off any retry that uses a fallback credit token. The code is read from `error.details.error_code` on the `invalid_request_error` response.